Aesthetic direction is the part of a prompt that tells Claude how an app should look and feel. When the goal is a more sophisticated design, including this direction produces dramatically better results from Claude, which builds interactive apps directly in conversation. One example is a request that a bucket list tool look like "a world-class iOS app" with clean, intentional graphic design, in which typography, spacing and hierarchy feel curated and thought-through.